# Five mistaken beliefs about Claude Platform on AWS

**"AWS runs the models."** Claude models on Claude Platform on AWS run on Anthropic-managed infrastructure. The product is a commercial integration for billing and access. AWS contributes the authentication layer (SigV4 request signing or an API key), IAM-based access control and AWS Marketplace billing.

**"It meets any requirement for AWS-operated AI."** An organization that needs AWS-operated Claude, requires FedRAMP High, or needs AWS to be the sole data processor should use Claude in Amazon Bedrock. That service runs entirely on AWS-controlled infrastructure, and AWS is the operating party.

**"It draws on Bedrock's capacity, or on the first-party API's."** Its capacity pool is separate from both. Workloads can run on more than one of the three platforms and fail over between them.

**"Features arrive on the Bedrock schedule."** Availability is typically same-day with the Claude API, and beta features pass through with `anthropic-beta` headers, though some feature limitations apply. The Amazon Bedrock release schedule governs the two Bedrock offerings, which carry only the betas that Bedrock supports. On `bedrock-mantle` those are requested with the `anthropic-beta` header, and on `bedrock-runtime` with the `anthropic_beta` field of the InvokeModel request body.

**"It is the same thing as Claude Enterprise from AWS Marketplace."** That purchase is a plan for claude.ai, the Claude chat product, and not an API platform. It is managed at claude.ai, with different account and migration behavior. Direct Anthropic accounts are yet another product: the first-party Claude API and claude.ai plans that Anthropic bills, managed in the Claude Console and at claude.ai.